Permission to make a call and the call's output travel in separate events in Claude Managed Agents (beta). When a permission policy demands confirmation for an agent, MCP, or custom tool call, the approval or denial goes out as `user.tool_confirmation`. When the agent calls a custom tool of yours, the session reports `agent.custom_tool_use`. Provided the call is allowed, the event that answers it is `user.custom_tool_result`.